**Do I need a delay after pressing a button in a Claude Code mod test?**

*Years of browser testing taught me to sleep or poll after a click. Should I do the same after `ui.press` on a drawing from `$.ui.mount`? And how does it know which button I mean?*

Skip the sleep. Every method on the handle returned by `$.ui.mount` resolves only once your mod's handler has finished running, so an `await` is enough and the very next line can check the outcome.

To pick an element, the methods use the `key` your mod assigned to it when drawing:

```typescript
await ui.press({ key: 'more' })  // the handler is done when this resolves
expect(await ui.find({ type: 'Text', text: /^Count: \d+$/ })).toBeDefined()
```

Here `more` is the key the mod gave its button.